A recruiter spent an afternoon on detailed instructions for a Claude skill and asks what part decides whether Claude will use them at all. Anthropic's "The Complete Guide to Building Skills for Claude" answers that the YAML frontmatter, the block of fields at the top of SKILL.md between `---` lines, is the most important part, because it is how Claude decides whether to load the skill.

The minimal required format has two fields:

```yaml
---
name: your-skill-name
description: What it does. Use when user asks to [specific phrases].
---
```

The guide says this is all that is needed to start. The name must be kebab-case only, with no spaces or capitals, and it should match the folder name. The recruiter fills in both fields and checks that the name and folder agree.